**Q: I'm building a service that pulls server listings from the MCP Registry and re-lists them. Is the `version` field an opaque string, or am I required to parse it?**

Parse it when you can, though this is a recommendation. The MCP Registry, currently in preview, says that aggregators such as your service SHOULD attempt to interpret published server versions as semantic versions (semver) whenever possible. The keyword is SHOULD, not MUST. Parsing won't always succeed, because the registry recommends semantic versioning but accepts any version string format other than strings that look like ranges. Values such as `1.0.0`, `2.1.3-alpha` and `2025.11.25` are semantic versions, while `2025-06-18` is an allowed non-semantic date. Your aggregator therefore needs a fallback for strings that fail to parse.